**Q: Designing an agent whose async tool kicks off builds that run many minutes. Thread or no thread?**

Probably no thread. A message thread on the Messages API (beta, header `message-threads-2026-08-12`) keeps a conversation on the server only briefly and expires 5 minutes after its last request. An async call that runs for minutes can outlast it. When you then send the call's late result, the outcome delivered once the build is done, the continue request returns a 404 `thread_not_found` and you have to replay the whole conversation.

The deciding question is how often that would happen. If most of your late results would hit the 404, leave the `thread` field out and send the full conversation on each request. If only a few would, a thread is workable as long as your code replays on the error.